**Per-thread caps do not exist in Managed Agents**

A per-thread spend cap is not something Claude Managed Agents (beta) offers. A multiagent session has a single session budget, a hard cap on cost at public list rates, and all of its threads draw on it. As that shared cap is reached, threads pause independently of one another. One thread can stop at `budget_reached` while a second completes the model request it has in flight.